When a Model Context Protocol (MCP) group has an ordinary matter to settle, the expected method is lazy consensus rather than a vote. A vote comes into play only when a decision is contested or carries high impact. This split between a default method and a reserved one comes from SEP-2149 (MCP Group Governance and Charter Template), the Final Process SEP created 2025-01-15, whose text reflects the design as accepted and not any later changes.